**Error code reference: `tag_key_not_list` (`400`)**

If `error.details.error_code` reads `tag_key_not_list`, the request tried to list a tag key's values or add to them, but that key takes any value. The Claude Admin API's project tags endpoints (beta) don't support either operation for such a key. No preparation is needed: set the value on the project without adding it first.